**`max_tokens` and the model's output limit**

`max_tokens`, as a field of a `models.settings` entry, supplies the `max_tokens` value for each call that a self-hosted Claude Managed Agents server makes to that model. `models.settings` is where the server's model catalog is changed or extended. The number may not be greater than the model's output limit. A model that you add gets `64000` by default, except when its ID is a known model's ID followed by a hyphen and more text.